**New here. After a tool call shows up on the stream, I got a user message and an agent message before any result. Is my Claude Managed Agents stream out of order? Async tools are on.**

The stream is fine. Async tools, in the Claude Managed Agents beta, let the agent keep working while a call runs, so other events can land between a call and its result. One valid excerpt, where `E1` is the ID of the call's event:

```text
agent.custom_tool_use      E1, deploy
user.message               "While that runs, draft the release note."
agent.message              the draft
user.custom_tool_result    E1
```

Match each result to its call by ID, and ignore position. A call has at most one result event on the stream of the thread that made it.